**Q: My understanding is that when I change the theme or editor mode through `/config` in Claude Code, it gets saved to my settings file. Correct?**

A: Correct, from Claude Code 2.1.119 onward. That release made `/config` settings, such as theme, editor mode and verbose, persist to `~/.claude/settings.json`. The same change brought them into the project/local/policy override precedence. In other words, the values you pick in `/config` take part in the layered system in which project, local and policy settings can override one another, so a value saved in `~/.claude/settings.json` is subject to that ordering.